Someone who wants to see a freedom-to-operate triage before configuring a practice profile can get one on assumed settings: US jurisdiction, lawyer role, middle risk appetite, and no playbook, so the analysis is done in full rather than compared with a list of positions. To keep those assumptions visible, each finding block and the reviewer note are marked `[PROVISIONAL]`. A closing line calls it "a generic run against default assumptions" and invites the user to run `/ip-legal:cold-start-interview`. This is the provisional mode of the `fto-triage` skill in Anthropic's claude-for-legal ip-legal plugin.